Claude Platform on AWS put the Claude API behind native AWS endpoints while Anthropic managed the infrastructure. It launched on May 11, 2026, with billing through AWS and authentication through IAM. Its coverage at launch included the full Messages API, the Files API, and the Message Batches API, together with Claude Managed Agents, Agent Skills, code execution, and tool use.